Choosing an Anthropic npm package for a TypeScript or JavaScript project starts with where the requests should go. If the application talks to the Claude API directly at api.anthropic.com, the package to use is `@anthropic-ai/sdk`. If the application needs to reach the Claude API through AWS Bedrock instead, the matching package is `@anthropic-ai/bedrock-sdk`, known as the Anthropic SDK for AWS Bedrock.